`launch-watcher` is part of Product Legal, a plugin listed in the Claude marketplace. It runs daily and monitors the launch tracker, Jira or Linear, for upcoming launches that likely need legal review. Those launches are flagged before product counsel gets surprised. One phrase that triggers it is "what launches are coming".